**When a variant has nothing inside it**

Lena, a contract developer, is writing a script that pulls an identifier out of every row of a client's spend report, and two categories give her no field to pull. She wonders whether she has overlooked one. The report uses the `anthropic_effective_spend_limits` data source from the Anthropic Terraform provider, which is in public beta.

She has overlooked nothing. The `items.scope` and `items.source` attributes each have seven variants, and the schema lists no nested attributes for two of them: `organization` and `usage_tier`. This holds under both `items.scope` and `items.source`.

The other five variants each list one read-only String: `service`, `rbac_group_id`, `seat_tier`, `user_id` or `workspace_id`. Lena's script therefore reads a nested attribute for those five and handles `organization` and `usage_tier` separately, without looking for an inner field.